**Getting a second review of a Linked billing app**

Contacting Anthropic support is how to ask for another review after a Linked billing app (Claude Platform OAuth, beta) is turned down. Republishing on one's own isn't available, and saving further edits won't trigger a review. A rejected edit to a live app isn't rolled back: it remains applied, while new links remain restricted to people on the app's **Test users** list. The Claude Console labels this state **Not approved**.